**Q: Local Claude Code session here. Why can't Claude use ListConnectors to show my claude.ai connectors?**

Because `ListConnectors` is available in cloud sessions only. It is a built-in Claude Code tool that lists installed claude.ai connectors, but a local session doesn't have it. To have Claude list your installed connectors with this tool, work in a cloud session. The related `SearchMcpRegistry` tool, which searches for claude.ai connectors by keyword, has the same limit and is also for cloud sessions only. Keep the two apart by purpose: `ListConnectors` reports the claude.ai connectors that are installed, while `SearchMcpRegistry` looks for connectors that match a keyword.